Send the request, then start listening: that order felt natural to the developer of a tabletop role-playing companion, where an agent narrates each scene. Players complain that scenes occasionally begin partway through.

A Claude Managed Agents stream only delivers events that occur after it opens, so anything emitted between the send and the connection is missed. The Python remedy is called stream-first. The code enters the stream's `with` block, sends the `user.message` inside that block while the stream is live, and then iterates.

```python
with client.beta.sessions.events.stream(session_id=session.id) as stream:
    client.beta.sessions.events.send(
        session_id=session.id,
        events=[{"type": "user.message", "content": [{"type": "text", "text": "Describe the tavern"}]}],
    )
    for event in stream:
        ...  # process events
```

Both calls live in the SDK's `client.beta` namespace. The stream can still fail or end early, so the app reconnects until it reads the status that ends the turn.